# Code review: a repository with a Claude Code plugin hook and checked-in configuration

A pull request adds Claude Code configuration for a team running version 2.1.207 (July 11, 2026). It contains these items:

```text
.claude/settings.json        sets pluginConfigs
.claude/settings.local.json  sets autoMode
plugin hook, shell form      ./notify.sh ${user_config.channel}
CLAUDE.md                    long, checked in
```

**Comment 1, the hook command.** This line will be rejected. As a shell-injection fix, Claude Code 2.1.207 began refusing `${user_config.*}` inside shell-form commands. For a hook there are two supported routes: switch to exec form, which takes an `args` array, or read `$CLAUDE_PLUGIN_OPTION_<KEY>`. The same rejection covered plugin monitors and MCP headersHelper commands, but their fix differs. They should read the value inside the script, from a config file or from the server's `env` block.

**Comment 2, `pluginConfigs`.** This key holds plugin option values, and 2.1.207 stopped reading it from the project-level `.claude/settings.json`. Please move the values to user settings, to `--settings`, or to managed settings, which are the only three places honored for them.

**Comment 3, `autoMode`.** Auto mode, a Claude Code permission mode, stopped reading `autoMode` from `.claude/settings.local.json` in the same release. That file resides in the repository. Each developer should set the key in `~/.claude/settings.json`.

**Comment 4, `CLAUDE.md`.** Consider running `/doctor` before merging. Version 2.1.206 (July 9, 2026) gave it a check that proposes trimming checked-in `CLAUDE.md` files by removing content Claude could derive from the codebase. The command had become a full setup checkup, able to diagnose and fix issues, in 2.1.205 (July 8, 2026), with `/checkup` as an alias.